**My pipeline converts Japanese reviews to Latin letters so they're easier for our team to read, then sends them to Claude. Anything wrong with that, and what else should I watch for?**

Send Claude the original Japanese instead. For optimal results, text should be submitted in its native script rather than in transliteration, which is the rewriting of one script in the letters of another. You can keep the Latin-letter version for your team. The other thing to watch is cultural and regional context. Effective communication often takes more than pure translation, so if Claude will be drafting replies to those reviewers, consider who they are and where they live. Both practices apply to multilingual work on any Claude model.